**What the MCP connector does for a managed agent**

"MCP connector" names the Claude Managed Agents (beta) feature that links an agent to Model Context Protocol servers. Once a server is connected, the agent has access to the external tools, data sources and services behind it. The protocol is standardized, so the connector is not tied to one particular service. A GitHub MCP server is one example: an agent connected to it can call tools that the server exposes, such as `list_issues` and `get_issue`.